**Is Claude streaming available on the cloud platforms, or only on the Claude API?**

*We may move from the Claude API to a cloud provider. I assumed Messages streaming was first-party only, or at best beta elsewhere.*

That assumption is wrong. Messages API streaming is stable on the Claude API, Amazon Bedrock, Claude Platform on AWS, Microsoft Foundry, and Claude Models on Google Cloud, in both the Anthropic managed and the Google managed form.

One endpoint needs care. Streaming is also stable on Amazon Bedrock's `bedrock-runtime` endpoint, but that endpoint does not stream plain server-sent events (SSE). If you wrote your own parser for plain SSE against the Claude API, don't expect `bedrock-runtime` to send that same format.